**One of my custom tool calls in Claude Managed Agents was marked `deny`. I assumed I could approve it anyway from my client, or at least that the agent would never find out. Right?**

Neither assumption holds. When a custom tool call in the Managed Agents beta has `evaluated_permission` (the outcome of its permission policy) set to `deny`, your application skips it and does not execute the tool. The agent is informed: it receives a tool result stating that the call was denied. Overriding isn't possible either. A `user.tool_confirmation` event is accepted only for calls that evaluated to `ask`, so sending one for a call the server denied under the `auto` policy gets a 400 error.